Attaching the same stage definitions and past decks to each new chat, and restating the same rules, is avoidable in Claude. Put those files and instructions in a project once, then start new chats inside it, and each chat draws on them. Sales work on a territory, key account, product line, or renewals fits this setup whenever it depends on a steady set of files and instructions.